**Hand-over: five figures, then the shares**

The hand-over of a measured latency search on a Claude API workload sets the baseline (the current setup), the two results and their ties side by side. They are compared on seconds at the chosen percentile, the second wait if there is one, quality, cost per task and the number of full passes. Under each result come the shares of its kept changes, meaning what moved when each was removed. If the search ended before a change was removed, that change shows its own measured ratio, labeled as such, and nothing more is billed merely to complete the report.